### Are some usage dimensions filter-only?

*Designing a query builder over Claude's organization usage report. I need to know which fields go in the "filter" dropdown and which go in the "group by" dropdown.*

Both dropdowns get the same list. `/v1/organizations/usage_report/messages`, the usage endpoint of the legacy Usage and Cost API, lets you filter on seven dimensions and group results by those same seven:

1. API key
2. Workspace
3. Model
4. Service tier
5. Context window
6. Data residency
7. Speed (standard versus fast mode)

This applies to Claude Console organizations calling with Admin API credentials. If your builder needs more dimensions, the Usage and Cost Analytics API (beta) reports usage and cost with more grouping and filtering dimensions, and it's the API intended for new integrations.